The top-level `event.id` of a Claude Managed Agents (beta) webhook identifies the event, not the individual delivery. Its value matches the `webhook-id` header, and every delivery attempt for that event repeats it. Because an endpoint can receive one event several times, use this ID as the deduplication key: a second arrival of the same `event.id` is a retry that you can discard.